**If one customer on my Claude-based platform gets banned, does everyone lose access?**

We serve several companies through a single Claude Platform organization, and I worry about one bad actor taking the rest down.

**Answer:** User profiles address this risk. A user profile is a record you create for each end customer (a person or company using Claude through your product), and you send its ID with that customer's requests. With those in place, a safety enforcement action, such as a restriction or a ban, can apply to a single user profile instead of your whole organization.

Say Company A and Company B each have a profile, and Company A's requests lead to enforcement. The action can land on Company A's profile. When it does, Company B's requests are unaffected.